# How Claude Code Action v1.0 chooses its mode

In v0.x of Claude Code Action, the GitHub action published as `anthropics/claude-code-action`, a workflow stated its mode by hand with an input such as `mode: "tag"` or `mode: "agent"`. Version 1.0 works out the mode from the context, and there are three possible outcomes.

**Automation mode** is selected when the workflow provides a `prompt` input. The action starts work immediately, and nobody has to mention @claude first. Scheduled tasks and pull request automation are the kinds of jobs that this mode fits.

**Interactive mode** is selected when there is no `prompt` but @claude is mentioned. Here the action waits for such mentions, responds to them, and creates tracking comments that show its progress.

**No action** is taken when the action finds neither a `prompt` nor an @claude mention.

This detection shapes the first items of the v0.x-to-v1.0 migration checklist. After the action reference changes from `anthropics/claude-code-action@beta` to `@v1`, the `mode` input is removed because it is now auto-detected. The older prompt inputs, `direct_prompt` and `override_prompt`, are both replaced by `prompt`, so a workflow that used either one runs in automation mode once converted.

Several other inputs become flags inside `claude_args`, the input that passes arguments to the Claude Code CLI: `max_turns` becomes `--max-turns`, `model` becomes `--model`, `allowed_tools` becomes `--allowedTools`, and `disallowed_tools` becomes `--disallowedTools`. The following migrated step has no `prompt`, so it responds to @claude mentions interactively:

```yaml
- uses: anthropics/claude-code-action@v1
  with:
    anthropic_api_key: ${{ secrets.ANTHROPIC_API_KEY }}
    claude_args: |
      --max-turns 10
      --allowedTools Edit,Read,Write
```